A business owner who looks for Salesforce in the manifest of Anthropic's small-business plugin will not find it listed there. The connection has an address that differs from one org to the next and uses an OAuth client of its own, so it is set up by the owner as a custom connector instead. That connector is the Headless 360 server, and it is the route by which the plugin's `crm-autopilot` skill reads from and writes to Salesforce.